**A pairing session: the picture is already online**

Priya and Tom were adding captions to a blog tool built on the Claude API's TypeScript SDK. Tom had begun writing code to download each picture and encode it.

"Every one of these has a web address," Priya said. "You can hand over the address itself."

Tom asked what that looked like. She explained that an image travels in a content block shaped `{ type: "image", source: {...} }`, and that `source` comes in two forms. With `{ type: "url", url }` the block points at an image on the web. With `{ type: "base64", media_type, data }` the image bytes ride inside the request, which suits a local file.

"Is there a separate method for images?"

"We use the same `client.messages.create` that handles our text requests. The user message's `content` becomes an array of blocks." She typed the whole call for Claude Opus 5.6:

```typescript
const response = await client.messages.create({
  model: "claude-opus-5-6",
  max_tokens: 16000,
  messages: [
    {
      role: "user",
      content: [
        {
          type: "image",
          source: { type: "url", url: "https://example.com/image.png" },
        },
        { type: "text", text: "Describe this image" },
      ],
    },
  ],
});
```

Tom noticed that the instruction came after the picture. Priya confirmed that this is the pattern for both source forms: image block, then the text block holding the question or instruction. Drafts whose pictures existed only on a writer's laptop would need the base64 form, she added, with the same arrangement of blocks. Tom deleted his download code and swapped in the blog's address for the example URL.